**`verdict_of` and `finding_ids`**

`verdict_of` and `finding_ids` are reply readers in the Claude Cookbook's scheduled repository reviewer (Claude Agent SDK for Python). The structured reply has already passed schema validation, yet these functions check `verdict` and `findings` again where the code uses them. `verdict_of` returns `concerns`, the state that draws attention, for a missing or unrecognized verdict. `finding_ids` yields an empty list, never a partial guess, if `findings` is not a list. `Verdict` and `VERDICT_VALUES` are the recipe's own definitions of the valid verdicts.

```python
def verdict_of(payload: dict[str, Any]) -> Verdict:
    match payload:
        case {"verdict": str(value)} if value in VERDICT_VALUES:
            return Verdict(value)
        case _:
            return Verdict.CONCERNS
```